The single circuit breaker in Inference hooks (Claude Enterprise only) counts webhook failures from prompt frames, tool call frames and file frames in one tally, and it stops enforcement when failures attributable to the AI security server are sustained. File frame failures are therefore enough to end the checks on prompts and tool calls along with the checks on files. One request stays outside the tally: the test prompt sent by **Test connection**.